Echoing Claude's assistant turn back to the beta tool runner does not count as a refusal in Anthropic's TypeScript or PHP SDK for the Claude API, because the runner goes on to execute the tools. A real denial pairs that assistant message with a user message that answers each call through its own `tool_result`. The method that takes the pair is `pushMessages`, shown here in PHP:

```php
$runner->pushMessages(
    ['role' => 'assistant', 'content' => $message->content],
    ['role' => 'user', 'content' => $toolResults]
);
```